Lucas publishes tax-workflow instructions for agents through an MCP (Model Context Protocol) server, and his customers use several different host applications. He worries that some hosts will be unable to open his material unless he offers it both as loose files and as a bundle. The MCP Skills Extension, SEP-2640 (created 2026-04-23), has only one retrieval form, which is individual file resources. Compatibility was the second reason why the Core Maintainers removed archives: two ways to serve one skill is a hazard. Hosts would have needed to support both forms to be certain of reading any skill, and a skill offered only as an archive would have been unreadable to a host implementing individual-file reads alone. With a single form, any conforming host can read any conforming skill, so Lucas serves each file as a resource and prepares no bundle.